**Using an agency's existing identity provider with Claude for Government**

An agency that runs Okta, ADFS, Microsoft Entra or another identity provider can have its members sign in to Claude for Government through it, provided the provider supports either OpenID Connect (OIDC) or SAML 2.0. The work starts in the provider, where Claude for Government is created as an application. It finishes under Identity and access, where a tenant administrator fills in the connection details that set up single sign-on.